Megan deployed Anthropic's example proxy code for her nonprofit's donor database. A newly created Slack channel gets 403 on every call, and a colleague suggests pasting whatever shows up in the logs into the config.

The 403 is the default behavior of Anthropic's sample Claude Tag gateway. It accepts only subjects listed under `principals` in `config.yaml`. An unlisted agent (Claude's identity in one Slack channel) is refused, and its full subject is logged. Before adding a logged subject, Megan confirms it starts with her **Subject prefix**, `wimse://identity.anthropic.com/org/<your organization ID>/agent/`. One that doesn't stays out, and any such entry already listed gets removed.

To admit every agent in her organization instead, she adds an `organization_principals` entry keyed by that prefix. The control subject, the reserved identity for the connection check, keeps its exact `principals` entry in both setups.